Mei, a data analyst, plans to hand an agent a folder of scripts to search, edit and run. Her platform team hosts agents with the Vercel self-hosted sandbox demo from Anthropic's claude-quickstarts repository, and she asks what the agent can actually do once its session starts, and whether file changes are real.

What executes inside each Vercel Sandbox is `runner/runner.mjs`. It is the Anthropic TypeScript SDK's `EnvironmentWorker.handleItem()`, the call that services one work item already claimed by something else, here the webhook function. It uses the default toolset of six tools: `bash`, `read`, `write`, `edit`, `glob` and `grep`. These operate against the sandbox's real filesystem, so shell commands run there and edits change real files. The workdir is `/workspace`, a plain directory. Vercel Sandbox has no volume API, so that working tree is gone when the sandbox stops.